**Web search and web fetch under the HIPAA configuration**

Web search is covered under Anthropic's Business Associate Agreement (BAA) in local Claude Code and Cowork sessions when a Claude Enterprise organization has applied the HIPAA configuration, the setting that puts those local sessions under the BAA. In Claude Code it is available without any action. In Cowork it stays off until an Owner turns on Web search in Organization settings > Capabilities. Web fetch, the feature where Claude retrieves a URL, is not available under the configuration.